**Q: What kinds of systems does the Enterprise Search plugin's source-management skill cover, and what can Claude do in each?**

The skill, part of Anthropic's anthropics/knowledge-work-plugins repository, lists six source categories. Each is written as a placeholder beginning with `~~` and comes with its key capabilities:

- **~~chat**: search messages, read channels and threads
- **~~email**: search messages, read individual emails
- **~~cloud storage**: search files, fetch document contents
- **~~project tracker**: search tasks, typeahead search
- **~~CRM**: query records (accounts, contacts, opportunities)
- **~~knowledge base**: semantic search, keyword search

Every one of these categories corresponds to a set of MCP tools, and the plugin's CONNECTORS.md file is the place to look up unfamiliar placeholders.